**After `client.files.download(...)` in the Anthropic Python SDK I wrote `file_content.text` to skip saving to disk, and I'm not getting the file's text. What's wrong?**

`text` is a method on that object, so it needs parentheses. The result of a Claude Files API download offers two in-memory readers, and both must be called: `read()` gives you bytes and `text()` gives you text.

```python
import anthropic

client = anthropic.Anthropic()

file_content = client.files.download("file_011CNha8iCJcU1wXNR6q4V8w")
text = file_content.text()
# or, for bytes: data = file_content.read()
```

Either one replaces `file_content.write_to_file("output.txt")` when you don't want a copy on disk. Downloads work only for files created by the code execution tool or by skills, not for user uploads.